The `prefix_mismatch_behavior` setting of the Claude API, given the value `"error"`, produces the prefix-check error on every Claude model with preserved thinking. The prefix check is what a request fails when a change to the system prompt, the tools or an earlier message has invalidated the thinking that follows it. Authors of libraries, proxies and gateways should run their tests with this value. If their code rewrites conversation history in a way that fails the check, the error appears no matter which of those models the test calls.